**Q: I'm a developer with no designer. Can I get screen mockups without leaving Claude Code?**

Try the `/design [brief]` skill. It drafts UI mockups, screen flows, landing pages, or posters as artboards laid out on a single canvas, and publishes the result as a Claude Design artifact.

```
/design a settings screen for a mobile banking app
```

Three conditions must all hold: you run Claude Code v2.1.265 or later, artifacts are available in your session, and the Design template is available on your account. If you use Claude Desktop on a third-party provider, a separate set of requirements applies.